**Q: So with the claude-for-legal cookbooks we get the architecture, but the integration, the testing and the legal judgment are still on us. Have I got that right?**

Yes. The managed-agent cookbooks in anthropics/claude-for-legal give you a working manifest structure, a reference architecture with security tiers, skills proven in the Claude Code plugins, and steering-event examples. A production-ready agent is not included. Your team has to wire the MCP connectors to your systems, set the cadence, configure notification routing, tune the prompts for your practice, and run your own evaluation before trusting the output. The repository also says that the agents do not replace a lawyer: "These agents monitor, extract, and draft. A lawyer reviews, verifies, decides."